A freelance developer has two client projects, one built on Claude Managed Agents and one written with an Anthropic SDK, and she wants to know what setup each needs before its activity appears in her monitoring tool. The answer differs by product. To export OpenTelemetry traces on the Claude Platform, Managed Agents and the Messages API need a destination configured in the Claude Console, meaning the place the traces are sent. Anthropic SDKs export traces automatically. So for the Managed Agents project she adds a destination in the Claude Console, and the SDK project exports its traces without that step. Anthropic announced these traces on October 14, 2026, in public beta.